Besides several Claude 4-generation models, the SDK tool runner (beta), which runs tools when Claude calls them, supports fourteen further models:

- Fable: `claude-fable-5`, `claude-fable-5-1`, `claude-fable-5-2`
- Mythos: `claude-mythos-5`, `claude-mythos-5-1`, `claude-mythos-5-2`, `claude-mythos-preview`
- Opus: `claude-opus-5`, `claude-opus-5-5`, `claude-opus-5-6`
- Sonnet: `claude-sonnet-5`, `claude-sonnet-5-5`, `claude-sonnet-5-6`
- Haiku: `claude-haiku-5-5`